With no OCSF JSON audit file produced by NVIDIA OpenShell 0.1.2 under the docker driver, evidence of what a sandbox did had to come from somewhere else. The openshell-policy project in anthropics/claude-quickstarts turned to the log stream of OpenShell's gateway, where the events arrive as text. Its `ISSUES.md` names this as the interim measure for the missing file and points to the Evidence part of ARCHITECTURE.md. The command that does the collecting is `agentpolicy collect-audit`.